An analyst wants to reuse a response rate from a trial forecast in her own slides. She needs to know when it was measured, under what conditions, and which publication first reported it.

Reports from Anthropic's Clinical Trial Forecast skill are written under a style guide with two rules on this. The first is that conditions travel with numbers, never the number alone, and that numbers carry their unit and timepoint. The second says: "Never launder a number through 'project knowledge': carry the original primary citation forward." A figure that has passed through the project's own notes must still point to the primary citation it came from. She should therefore find the unit, the timepoint and the condition beside the figure, along with a citation she can trace to its origin.